**Q: If a participant gets pregnant mid-trial, how long does a protocol drafted with Anthropic's clinical-trial-protocol skill keep tracking her?**

Until the pregnancy ends, whatever the result. The Step 4 subskill (`04-protocol-operations.md`) of the clinical-trial-protocol skill in the anthropics/life-sciences repository has Claude write protocol Section 8.3.9, Reporting of Pregnancy, so that each reported pregnancy is followed through delivery to its outcome. The listed outcomes are live birth, miscarriage, elective termination, ectopic pregnancy and stillbirth. An outcome report then records the pregnancy outcome, complications and birth defects, if any. Information on the infant's health at birth is collected only if the participant consents to it.